An MCP Server for GitHub wraps a large amount of GitHub functionality and exposes it as a standardized set of tools through the Model Context Protocol (MCP). A chat application connects to this server instead of implementing everything from scratch. That connection gives Claude the tools for GitHub's API that it needs when a user asks, "What open pull requests are there across all my repositories?"